In the old release, the `mcp` lists and `CMA_MCP__ALLOWED_HOSTNAMES` should contain neither the host of any `wag` credential nor the host of any authorization server while you roll back self-hosted Claude Managed Agents. A `wag` credential is the vault credential for workload authorization grants (beta), which get agents OAuth access tokens. A server may then be unable to start because another setting lists those hosts. In that case, take the hosts out of that setting as well, together with any entry left empty.